A sync job at a publishing house copies newly added Claude add-ons into an internal wiki. It stores the time of its last run and asks only for items created after that moment. Now and then an add-on never reaches the wiki.

The gap comes from how `GET /v1/organizations/plugins` works in the Plugins API for Claude Enterprise. The endpoint does accept date filters as RFC 3339 timestamps: `created_at[gte]`, `created_at[gt]`, `created_at[lte]` and `created_at[lt]`. However, a plugin might enter the list with a `created_at` earlier than the previous listing, and `created_at[gt]` then skips it.

The dependable method is to fetch the full list and compare `id` values with the earlier list. In the Python SDK, where `previous_ids` is the set saved by the last run:

```python
client = anthropic.Anthropic()

current_ids = {plugin.id for plugin in client.organization.plugins.list(limit=20)}
new_ids = current_ids - previous_ids
```

The key needs the `read:plugins` scope.